# Decision guide: which parameters to keep when counting tokens

You have a request body ready for the Claude API's `POST /v1/messages` and want its size first. The beta Token Count API, `POST /v1/messages/count_tokens`, returns the token count of a Message (tools, images and documents included) without creating it. Three parameters raise the question of whether to strip them before counting.

| Parameter | What it is for | How the counting endpoint treats it |
|---|---|---|
| `billing_policy` | Declares the organization billed when the body goes to `/v1/messages` | Accepted, otherwise ignored |
| `compaction` | Asks `/v1/messages` to summarize the conversation | Accepted and ignored |
| `resumption` | Continues a paused turn | Accepted, and the block its token stands for is counted |

**If the body has `billing_policy`,** leave it in. The endpoint takes it so that you can count the exact body you plan to send. Counting tokens bills nobody, which is why no user profile is required for the call.

**If the body has `compaction`,** it can stay, but read the result correctly. The number describes the conversation in `messages` as you sent it, with no summarizing applied.

**If the body has `resumption`,** keep it when you want the size of the request that continues a paused turn. One condition applies: in the fields that the counting endpoint accepts, your request must match the paused request. The resumption token is not used up by counting.